Marcus, a bookkeeper, approved an invoice-processing workflow in his AI application last week. Today the application asks him to approve the same workflow again, and he suspects it forgot his answer.

If the workflow is a skill served through the MCP Skills extension (`io.modelcontextprotocol/skills`), a repeated prompt can be required behavior. A skill is a directory with a `SKILL.md` file and optional supporting files, served by an MCP server. When the host application persists a user's approval, that approval MUST bind to the complete set of file URIs and digests, the SHA-256 fingerprints of the files. A changed, added, or removed file revokes it, and the host MUST obtain approval again before loading or executing. One edited reference file is enough to trigger the new prompt, even under an unchanged skill name. Host support for the extension is still being implemented.